**A friend said Anthropic had Claude play Pokémon with a folder for notes. How did older and newer models compare?**

Anthropic's April 2026 agent harness article reported on this. A memory folder lets Claude write context to files and read it back later. Sonnet 3.5 treated it as a transcript, writing down what non-player characters said rather than what mattered. After 14,000 steps it had 31 files, including two near-duplicates about caterpillar Pokémon, and was still in the second town.

At the same step count, Opus 4.6 had 10 files organized into directories, three gym badges and a learnings file distilled from its own failures. One line read:

```
- Gen 1 Bag Limit: 20 items max. Toss unneeded TMs before dungeons.
```